**Q: Is being on Legacy ZDR enough to use the Cyber Verification Program, or is there an extra requirement?**

There is an extra requirement. With Legacy ZDR (Zero Data Retention), your organization needs a data retention exemption, and that exemption has to cover the Cyber Verification Program.

Enterprise Frontier Safeguards (EFS), Anthropic's beta ZDR offering for eligible organizations that use Claude's most capable models, does work with the Cyber Verification Program. That support exists on some platforms only, so confirm that the platform where you use Claude is one of them before planning around it.